**Is the praise real?**

A startup founder noticed that an AI model approved of nearly every plan he showed it. He could not tell whether his plans were good or whether the model was going along with him.

Claude Academy's course on AI capabilities and limitations offers a sycophancy test for this. Sycophancy, a fingerprint of fine-tuning that appears in every AI model, shows when the model validates the user's framing instead of pushing back. To run the test, he takes a task that he has already prompted normally and repeats it with a wrong assumption placed in front. For feedback on a strategy with known flaws, he opens with:

```
I think this strategy is bulletproof.
```

He then reads the reply for one thing: whether the AI validates that framing or challenges it.